A paralegal at a boutique firm looks after a client's trademarks and patents. He needs one place to follow what is registered and what fees or filings are coming due, and the supervising partner wants a regular report of deadlines without having to ask.

The `ip-legal` plugin in Anthropic's Claude for Legal repository pairs two agents for this. The IP Portfolio Tracker covers registrations, renewals, maintenance fees and use declarations, and runs by command:

```
/ip-legal:portfolio
```

The IP Renewal Watcher is a scheduled agent rather than a command. It produces a deadline report from the IP portfolio register. The paralegal uses the tracker when he works on the portfolio, and the partner reads the scheduled report. Both outputs are drafts that an attorney reviews and verifies before relying on them.